Admins who want to roll out MCP connectors to everyone in their organization through their identity provider can do so with a beta that Anthropic announced for Claude on June 18, 2026. Okta comes first among the identity providers it works with. Anthropic calls the feature enterprise-managed authorization.